A new hire is reading her team's logs and sees IDs beginning `agent_` and `sesn_`, along with messages labelled `user.` and `span.`. She asks what the pieces are and how they fit.

They come from the four core primitives of Claude Managed Agents. The Agent (`agent_…`) is a reusable, versioned configuration: model, system prompt, tools, MCP servers, skills and a multiagent roster. The Environment is where sessions run, either an Anthropic cloud sandbox or a self-hosted one, and it is not versioned. The Session (`sesn_…`) is one running instance of an agent in an environment, holding the conversation history and sandbox state. Events are messages that travel both ways: the client sends `user.*` and `system.*` events and receives `agent.*`, `session.*` and `span.*` events. In her logs, `user.` lines went out and `span.` lines came back.